Order matters when Claude requests, say, `web_fetch` and a developer's own inventory lookup together as parallel calls. The Claude API hands control to the application before the Anthropic-run tool executes, and it holds that tool until the client tool results come back. An application can recognize the state by two signs: the response has `stop_reason: "tool_use"`, and it contains a `server_tool_use` block with no result block.